**Q: Slash commands that run shell inline. What to test?**

Four things, according to Level 6, Bash Execution Testing, in the testing-strategies reference that ships with the command-development skill (plugin-dev plugin, `anthropics/claude-plugins-official`). Claude Code slash commands run bash with the !` syntax, an exclamation mark followed by a command in backticks. Verify that those commands execute correctly and that their output is included in the prompt. Then check how the slash command copes when a bash command fails. The last item is a security check: only allowed commands should run.